"Rereading the stored manual costs a tenth of normal, right?" asks a teammate on a drone-rental support bot. The bot runs on Claude Opus 5, and the team is pricing three possible replacements.

A tenth is right for Claude Opus 5 and wrong for the candidates. With prompt caching, a read of a stored prompt is billed as a share of the model's base input price, and that share varies:

- 10%: Claude Opus 5
- 5%: Claude Opus 5.6, Claude Opus 5.5, Claude Sonnet 5.6, Claude Sonnet 5.5
- 2.5%: Claude Fable 5.2, Claude Mythos 5.2, Claude Fable 5.1, Claude Mythos 5.1

Per million tokens read, Claude Opus 5 costs $0.50 (10% of $5). Claude Opus 5.6 works out to $0.20 (5% of $4), Claude Sonnet 5.6 to $0.10 (5% of $2), and Claude Fable 5.2 to $0.20 (2.5% of $8).